"Fan out, then dedupe" is a rule for meeting notes in the `/pre-meeting` skill of Anthropic's Claude for Financial Advisors plugin. Working with a meeting-intelligence tool such as Zocks, Claude is told to resolve the household's contacts, list their past meetings, and pull the AI results and summaries for each meeting. It then collapses them into one current picture instead of listing each copy. The skill's reason is that per-meeting extractions repeat near-duplicate household and financial detail from one meeting to the next.